A developer at a furniture retailer opens the Verification Portal expecting to agree to some terms and finds a differently labeled button instead. The retailer wants Enterprise Frontier Safeguards (EFS, in beta) for an internal inventory tool on Claude Models on Google Cloud (Anthropic managed).

The label on the portal's **Enterprise Frontier Safeguards** card tells you where the company stands. **Apply** means the company still has to apply for EFS. **View** means someone at the company already submitted an application. Look at the application's page next: if it shows **Finish setup**, click that to reach the terms. If it doesn't, the next step is to wait for the decision.

When the portal won't open at all, or none of these cases explains the missing access, ask your Anthropic account team or contact Anthropic support.